**Reference: The Tools of Windsor.ai for Paid Media**

Windsor.ai for Paid Media is a Claude marketplace plugin for running and reporting on campaigns in Google Ads, Meta Ads (Facebook, Instagram), TikTok Ads, LinkedIn Ads, Microsoft Ads (Bing) and Amazon Ads from one chat. Its listing on claude.com gives 19 tools by name, without individual descriptions. The grouping below follows the words in the names.

Two names mention actions:

```
list_actions
execute_action
```

Five mention data, fields or options:

```
get_data
get_fields
get_options
get_custom_fields
create_custom_field
```

Three mention connectors:

```
get_connectors
get_connector_authorization_url
get_connector_connect_info
```

Four mention destinations:

```
get_destinations
get_destination_setup_info
get_destination_tasks
create_destination_task
```

The remaining five mention the user, a subscription, Windsor or files:

```
get_current_user
get_subscription_url
get_windsor_login_url
contact_windsor
upload_files
```

A few naming details are easy to confuse. The action pair mixes plural and singular, with `list_actions` beside `execute_action`. The same pattern holds for `get_custom_fields` and `create_custom_field`, and for `get_destination_tasks` and `create_destination_task`. Three names end in `_url`: `get_connector_authorization_url`, `get_subscription_url` and `get_windsor_login_url`.

For the changes that the plugin makes to ad accounts, the listing states that Claude asks the user to confirm each one. It adds that a new campaign, ad set or ad starts out paused or as a draft.